**208 employees building reusable Skills**

Among the people actively building and sharing reusable Claude Skills were employees from Legal, HR and Enterprise Transformation, 208 in all. Over a two-month span, their company's license count doubled, moving from 1,000 to 2,000. Both figures come from Anthropic's case study of Jamf, the software company that secures and manages Apple devices and adopted Claude Enterprise for its workforce.